Reason codes that are inconsistent or heavily "Other" are something a morning production meeting should hear about. Instead of being handled as data to clean up, the problem goes into the report as a coverage finding in its own right. That is how Claude is told to handle it by the `daily-production-report` skill, which writes the morning production report in Anthropic's Claude for Manufacturing plugin.